**Annotated configuration: which half of an MCP server setup goes where (Claude Messages API, beta)**

The MCP connector links a Messages API request to an MCP server's tools. In beta, such a server can join a conversation already in progress while the `tools` array stays as it was. The setup has three parts, shown here for the Python SDK call `client.beta.messages.create` on `claude-opus-5-6`.

**Part 1: headers.**

```python
betas = ["inline-tools-2026-09-15", "mcp-client-2026-09-15"]
```

The second entry may be `mcp-client-2026-11-21` instead. Include one `mcp-client` header only, and confirm that your platform accepts it.

**Part 2: how to reach the server.**

```python
mcp_servers = [{
    "type": "url",
    "url": "https://mcp.example.com/calendar",
    "name": "calendar",
    "authorization_token": "YOUR_TOKEN",
}]
```

These four connection fields live at the request level, in `mcp_servers`, exactly as they do for a server used from the start.

**Part 3: when its tools appear.**

```python
add_calendar = {
    "role": "system",
    "content": [{
        "type": "tool_addition",
        "tool": {
            "type": "tool_definition",
            "definition": {"type": "mcp_toolset", "mcp_server_name": "calendar"},
        },
    }],
}
messages = [
    {"role": "user", "content": "What is on my calendar tomorrow?"},
    add_calendar,
]
```

The system message follows the user turn, and the calendar tools are offered from that position on. Its `tool_addition` block identifies the server through `mcp_server_name` alone; a URL or token is never placed in it. The nested `mcp_toolset` is no special variant. It is the object you could list in `tools`, and it may include `default_config` and `configs`.

Pass `betas`, `mcp_servers` and `messages` to the call along with `model`, `max_tokens` and the existing `tools`, where a tool such as `get_weather` stays declared. Adding the server late does not alter the MCP connector's data retention terms, which apply to any request that uses the connector.